Requests, folders, and environments in a Bruno API collection stay as plain files on the user's own machine when the collection is worked on from Claude. The plugin making this claim is Bruno, whose Claude marketplace listing states: "Requests, folders, and environments stay as plain files on your machine." It is used to discover, inspect, edit, and run those collections.